Skipping the Python tool runner hands several jobs to the application: it checks each tool input, decides what every stop reason means, and adds turns to `messages` on its own. That trade makes sense only for code that does not use the runner and still needs Claude API output token by token with tools available. Such code marks each user-defined tool with `"eager_input_streaming": True` and repeats this Python call once per turn:

```python
client.messages.stream(
    model="claude-opus-5-6",
    max_tokens=64000,
    tools=tools,
    messages=messages,
)
```

Used as a `with` block and wrapped in `while True:`, the call forms the manual streaming tool loop.